**I spend Fridays skimming agent transcripts. Is there a better way?**

*Our agents on self-hosted Claude Managed Agents touch our repos and internal systems, and reading everything by hand doesn't scale.*

Your situation is one of the three where risk detection, the daily review of sessions by Claude, is a good fit:

- **Agents work with code, credentials, or internal systems.** Risk detection can show when an agent misuses that access, so nobody has to read every session history.
- **You want to know how to fix a risk.** Each finding includes a recommended fix.
- **You want to stop an agent that keeps taking risky actions.** Risk detection can pause agents automatically.

The review can miss risky behavior or flag a session by mistake, and checks skip very large sessions.